**Does a new MCP server require a certificate renewal?**

Each route added to a Claude Enterprise MCP tunnel brings a new hostname, and whether that means a renewal depends on what the proxy holds today. No renewal is needed with a wildcard, which is the kind the setup component provides. With a non-wildcard, obtain a replacement that includes the new hostname in addition to the existing ones. The certificate in question is the server certificate of the tunnel stack's proxy.